**Who makes the randomization schedule in a protocol built with Anthropic's clinical-trial-protocol skill, and who settles authorship?**

The skill's Section 10.5 guidance assigns the randomization schedule to the biostatistician. That person also writes the statistical analysis plan (SAP), reviews and validates the sample size, performs the analyses, including interim analyses if they are planned, prepares statistical sections and supports regulatory submissions.

Publication and authorship decisions belong to the steering committee, if the study has one. Its members are the Principal Investigator (PI), the sponsor, key opinion leaders (KOLs) and the biostatistician. Besides publication matters, the committee handles protocol design and amendments and provides study oversight.